Would a company run the same way if it were rebuilt today with everything AI can do? The answer is always no, according to the executive who asks her customers that question, Tribe AI CEO Jaclyn Rice Nelson. She told Anthropic that her reason for founding Tribe AI was the distance between AI technology from companies like Anthropic and an enterprise's ability not just to use it but to get value out of it.